**Q: Where do I set up groups and roles in Claude Enterprise, in Claude or in our identity provider?**

Both, for different jobs. In Claude Enterprise, groups (named sets of members) and their role assignments live in Organization settings, so that's where you decide which role, or set of permissions, each group carries. Membership, meaning who belongs to each group, syncs from your identity provider over SCIM. For a syncing organization, the identity provider determines who is in a group, while Organization settings hold the group's role. Organizations that don't sync create their groups by hand in Organization settings.